**Q: One of our new clients says Anthropic approved them for ZDR a while back. Do they have to go through the whole application again for us?**

A: They don't. An end customer that Anthropic already approved links your user profile and doesn't apply again. You still create a Claude Platform user profile for them and an enrollment link for that profile. For customers who do need to apply for zero data retention (ZDR), only an admin of their Anthropic organization can do so from the link. A customer with no Anthropic organization creates one from the link.